A beekeeping co-op's assistant needs to keep hive inspection notes from one week to the next. Its developer goes through the tool list hunting for something named "save note" or "recall" and finds nothing of the kind.

Nothing is missing. In Claude Managed Agents, notes that outlive a session belong in a memory store (public beta), a workspace-scoped collection of small text documents. Once a store is attached, it appears inside the session container as a directory at `/mnt/memory/<store-name>/`, and each memory is an ordinary file there.

Managed Agents has no dedicated memory tools. The agent uses the same six file tools it uses elsewhere: `bash`, `read`, `write`, `edit`, `glob` and `grep`. It can `glob` for last month's inspection files, `grep` them for "queen sighted", `read` the match and `edit` it with today's findings. Credentials, API keys and tokens must stay out of these files.